# Walkthrough: the share capture lifecycle in the Zoom plugin's Windows example

The partner-built Zoom plugin in the anthropics/knowledge-work-plugins repository includes a Windows Meeting SDK example that receives raw frames from a participant's screen share. Its wiring lives in one function, `onInMeeting`:

```cpp
void onInMeeting(IMeetingService* meetingService) {
    initializeShareCapture(meetingService);

    g_shareEventListener = new MeetingShareCtrlEventListener(
        [](unsigned int userId) {
            std::cout << "Starting capture for user " << userId << std::endl;
            startShareCapture();
        },
        []() {
            std::cout << "Stopping capture" << std::endl;
            stopShareCapture();
        }
    );

    g_shareController->SetEvent(g_shareEventListener);

    unsigned int sharingUser = getSharingUserId();
    if (sharingUser != 0) {
        startShareCapture();
    }
}
```

First, `initializeShareCapture()` obtains the share and recording controllers and creates the renderer delegate, the object that receives frames. Next comes the listener, built from two lambdas: one starts capture when a share begins, the other stops it when a share ends. `SetEvent()` attaches the listener to `g_shareController`, an `IMeetingShareController`.

The last lines cover a share that is already running. `getSharingUserId()` returns 0 when nobody is sharing, so any other value triggers `startShareCapture()` right away. Both paths follow the guide's timing advice: subscribe after sharing starts, not before, and confirm that someone is sharing, since otherwise no share data arrives.

Teardown is a separate function:

```cpp
void cleanup() {
    stopShareCapture();

    if (g_shareRenderer) {
        // Renderer will be destroyed when unsubscribed
        g_shareRenderer = nullptr;
    }

    delete g_shareDelegate;
    g_shareDelegate = nullptr;

    delete g_shareEventListener;
    g_shareEventListener = nullptr;
}
```

The delegate and the listener are deleted explicitly. The renderer is not deleted; its pointer is only cleared, because, as the comment puts it, unsubscribing destroys it.